Missing chat history and missing uploaded skills were the two symptoms that some Windows users saw after Microsoft 365 received its September and October 2026 updates. The problem was reported for some users rather than all of them, and Anthropic stated that it was working on a solution together with Microsoft. Those symptoms showed up in the Claude add-in, Claude for PowerPoint.